**Recording a session to the cloud with the Zoom Video SDK for Linux**

Cloud recording starts with a permission check: `canStartRecording()` should return `ZoomVideoSDKErrors_Success` before `startCloudRecording()` is called. A recording can then be paused, resumed, stopped or checked with `pauseCloudRecording()`, `resumeCloudRecording()`, `stopCloudRecording()` and `isCloudRecording()`. To be told about recording status, implement `onCloudRecordingStatus()` in the delegate. The Zoom plugin's singleton-hierarchy guide (partner-built, anthropics/knowledge-work-plugins) puts the control calls on the Recording Helper, `IZoomVideoSDKRecordingHelper`, returned by the SDK object's `getRecordingHelper()`.

```cpp
IZoomVideoSDKRecordingHelper* rec = video_sdk_obj->getRecordingHelper();

rec->pauseCloudRecording();
rec->resumeCloudRecording();

bool isRecording = rec->isCloudRecording();
```